`request-id` is a header on Claude API responses, and it's one of two things to send support when asking for help with a thinking problem. The other is the whole error message. For an error such as `messages.{i}.content.{j}.thinking.signature: Field required`, copy the complete text you received and include it with the header from that response.